**Where the load-test results appear**

Priya maintains a recipe-search MCP server and has been timing repeated tool calls with a stopwatch and a spreadsheet. She wants one readable report on screen instead.

The MCP Inspector's load test calls a tool repeatedly and concurrently, then produces a single latency and error-rate summary. In the web client, that summary is shown as tables. From the command line, whether she uses the CLI or mcpdo (which runs against an already open connection), it goes to stdout. With `--format text`, or with no `--format` when stdout is a terminal, she gets a short, readable table. The table is in colour unless `NO_COLOR` is set, and mcpdo prints the same table.

```bash
mcp-inspector --cli <server> --method tools/call --tool-name search \
  --tool-arg query=mcp --load --format text
```